**Hook commands and local MCP servers in Claude Desktop**

Hook commands and local MCP (Model Context Protocol) servers in Claude Desktop on Claude for Government run as programs under the user's own account. Neither of the app's sandboxes contains them. They are outside the sandbox virtual machine, which executes shell commands and model-written code for Cowork and for file analysis in Chat, and they are also outside the sandbox used by Code sessions.